**The `questions` array (Claude Agent SDK)**

`questions` is the array in the input of `AskUserQuestion`, the Claude Agent SDK tool that Claude calls to ask clarifying questions. Your `canUseTool` callback receives it. Each entry has four fields: `question` is the full text to display, `header` is a short label, `options` holds the choices, and `multiSelect` says whether several selections are allowed.

```json
{
  "questions": [
    {
      "question": "How should I format the output?",
      "header": "Format",
      "options": [
        { "label": "Summary", "description": "Brief overview of key points" },
        { "label": "Detailed", "description": "Full explanation with examples" }
      ],
      "multiSelect": false
    }
  ]
}
```